**Nearest wins, except twice**

When a Slack channel and its workspace both store a value, the channel's value applies for four of the six Claude Tag settings, because the channel is the nearer level. Those four are `enabled`, `model`, `environment_id` and `guest_policy`. Standing guidance is combined across all levels, which is how `instructions` works. How Claude takes part in a channel comes from that channel alone, which is the rule for `reply_mode`. These settings belong to the beta Claude Tag API for Claude Enterprise organizations.